A developer building a study-notes app has students summarizing the same lecture PDF many times, and her server sends the whole file with every request. The Claude Files API removes that repetition. She uploads the PDF once, receives a file object with an `id`, and passes that value as `file_id` in a content block of the user message in a Messages API request. With the Python SDK:

```python
client = anthropic.Anthropic()
uploaded = client.files.upload(
    file=("document.pdf", open("/path/to/document.pdf", "rb"), "application/pdf"),
)
file_id = uploaded.id

response = client.messages.create(
    model="claude-opus-5-6",
    max_tokens=1024,
    messages=[{"role": "user", "content": [
        {"type": "text", "text": "Please summarize this document for me."},
        {"type": "document", "source": {"type": "file", "file_id": file_id}},
    ]}],
)
```

The instruction goes in a `text` block and the PDF reference goes in a `document` block. Referencing a `file_id` works on all models that support the given file type.